Cutting off an organization's users and other systems can take just one careless request, because a write to a Claude IP allowlist overwrites the stored list in full. Whatever the write omits is deleted. The safe order is to fetch the current ranges first and then submit the complete set that should remain. In the Claude Admin API, where this feature is in beta, fetching is `GET /v1/organizations/ip_allowlist` and overwriting is `POST` to that same path.